The **Federated agent access** page, listed under **Claude Tag** in Claude's admin settings sidebar, is where an organization connects a Google Cloud identity. In its **Cloud roles** section, clicking **Connect a Google Cloud identity** opens the connection dialog. The step needs an organization Owner or an admin with full Claude Tag management permission. Once the identity is connected, Claude exchanges a short-lived identity token at a workload identity pool that the organization created and calls Google Cloud APIs with the result.